Camille runs endpoint security at a manufacturer. Engineers run Claude tasks on their MacBooks and Windows laptops, where code executes in an isolated virtual machine (VM). She wants activity inside that VM to appear in the console her analysts already watch, without adopting another tool.

Claude Cowork supports this for local sessions, which are sessions that run on the user's computer. Admins can run their organization's endpoint detection and response (EDR) sensor inside the VM on that computer. Activity in the VM then reports to the console the security team already uses.

Two conditions shape Camille's rollout. The capability is in beta on macOS and Windows, which matches her fleet. It also doesn't cover sessions in the cloud, so any Cowork task that runs on Anthropic's infrastructure falls outside what the sensor reports.